Sketching a client library for a construction firm's Claude Enterprise tooling, a developer drafts three removal functions: one for uploads in claude.ai conversations, one for uploads in projects, and one for a project's text notes.

The Claude Compliance API needs only two endpoints for that. Delete file handles chat files and project files alike. A project's plain-text documents (attachments whose `type` is `project_doc`) go to Delete project document, which removes a single document by ID. The functions can share one request builder, since every delete endpoint uses the same `DELETE` pattern, with the Compliance Access Key in `x-api-key` and `anthropic-version: 2026-10-21`. Only the URL changes.

Both calls are permanent and require `delete:compliance_user_data`. Delete file does not remove a copy of the file in a chat's cloud session, nor the copy that a chat with code execution on keeps for running code.